**Describing an operation and running it**

To offer a one-click email operation, Anthropic's Email Agent Demo needs a description of the operation with its parameters, and code that carries it out. The description is an exported `config` object holding template metadata and a parameter schema. The code is an exported `handler` function, which performs its steps by calling `ActionContext` methods, for example:

```typescript
await context.archiveEmail(emailId);
```

A TypeScript file with these two exports, placed in `agent/custom_scripts/actions/`, is what the demo calls an action.